**We pointed the Claude Science desktop app at a custom data directory, so I figured everything moved out of `.claude-science`. Why is that folder still in use?**

Setting another data directory doesn't relocate everything. In the now-closed Claude Science desktop app, the data directory is where conversations, artifacts and workspace files go, and it is simply the default data folder until you set a different one. Two things stay in the default data folder no matter where the data directory points: the member's sign-in tokens and the shared package environment. That default folder is `~/.claude-science/`, or `%USERPROFILE%\.claude-science\` on Windows.